**Running the Agent SDK shopping agent on AWS Bedrock**

Two lines between building the options and opening the client are enough to send a customer-facing shopping agent's model calls to Bedrock in `us-east-1`. One line updates the environment with the Bedrock switch and the region, and the other assigns the Bedrock model id `us.anthropic.claude-sonnet-5-5`.

```python
from claude_agent_sdk import ClaudeSDKClient
from shopping_agent_sdk import make_options

options, toolset = make_options()
options.env.update({"CLAUDE_CODE_USE_BEDROCK": "1", "AWS_REGION": "us-east-1"})
options.model = "us.anthropic.claude-sonnet-5-5"
async with ClaudeSDKClient(options=options) as client:
    ...
```

Anthropic shows this pattern in the deployment guide of its commerce-agents repository.